**Keeping `sudo` from recording an Agent Proxy token**

Some `sudo` configurations can record a token as you paste it. Before storing a token for Claude Code's self-hosted Agent Proxy on a Linux VM, run `sudo -l` and look for `LOG_INPUT`, `log_input`, or `log_ttyin`. Finding any of them means `sudo` should be left out: sign in as root without it and start the token-saving script directly. Otherwise, launching the script through `sudo` is the normal route. In both cases the token is entered in your own terminal, at the script's prompt and not before. The script is `/usr/local/sbin/save-agent-proxy-secret`.